**Support reply: "My blank-slate session request keeps returning 400"**

Thanks for sending the request. You are creating a Claude Managed Agents session with `agent_with_overrides`, which alters an agent's configuration for one session, and you set `model`, `tools` and `mcp_servers` to `null` to mean "use nothing special". In this object, `null` (or `[]` for a list field) means the session runs with the field cleared. To keep the agent's value, omit the field, and the session inherits it from the referenced agent version.

Clearing always works for `system` and `skills`. The three fields you cleared are the exceptions:

- **`model`:** `model: null` is always rejected with 400 `agent_model_required`. Omit it or supply a model.
- **`tools`:** clearing returns 400 while the session's effective `skills` is non-empty, since skills require the `read` tool.
- **`mcp_servers`:** clearing returns 400 while the effective `tools` still contains an `mcp_toolset` that references one of the agent's servers.

"Effective" means the value after overrides are applied, whether inherited or replaced.

You mentioned that the real goal is a session without the agent's MCP servers. That takes two overrides in the same request: a `tools` list without those `mcp_toolset` entries, and a cleared `mcp_servers`. In the Python SDK:

```python
session = client.beta.sessions.create(
    agent={
        "type": "agent_with_overrides",
        "id": agent.id,
        "tools": tools_without_mcp,
        "mcp_servers": [],
    },
    environment_id=environment_id,
)
```

Build `tools_without_mcp` as the agent's tool list minus the `mcp_toolset` entries. An override replaces the list in full, so anything missing from it is unavailable to the session. With `model`, `system` and `skills` omitted, all three come from the agent.